Before a team meeting, an engineering manager is asked which interface add-ons for Claude Code exist in Anthropic's playground repository and whether the team should treat them as advice from Anthropic. She needs a short, accurate answer to both parts.

The `claude-code/mods/` folder of the anthropics/claude-code-playground repository contains three mods, meaning plugins that change what Claude Code does or draw their own UI:

- `blast-radius` holds a risky shell command and shows what it would change.
- `replay-theater` steps through the file edits Claude made in the last turn.
- `token-weather` draws a live forecast of the context window above the prompt.

On the second question, the answer is no. The repository describes its Claude Code setups, mods included, as personal setups shared as-is, not recommendations. She can tell the team that the three are examples to look at and that none is presented as a recommended configuration.